A personal skill, agent or command that works in local Claude Code but is absent from a cloud session is probably stored in your home directory, which the session's fresh clone doesn't include. Moving it into the repo's `.claude/` directory and committing it fixes that, and skills you enable on claude.ai load in cloud sessions automatically. The user-level items that stay on your machine are `~/.claude/skills/`, `~/.claude/agents/`, `~/.claude/commands/`, `~/.claude/CLAUDE.md`, and any plugin turned on only by `enabledPlugins` in `~/.claude/settings.json`.